Under the name `anthropic.Model`, the Claude API Go SDK declares nothing more than an alias for `string`. Selecting a model therefore requires no typed constant. The model's id, written as an ordinary string literal, is assigned straight to the `Model` field of the request struct `anthropic.MessageNewParams`, as with Claude Opus 5.6 below.

```go
params := anthropic.MessageNewParams{
    Model:     "claude-opus-5-6",
    MaxTokens: 16000,
    Messages: []anthropic.MessageParam{
        anthropic.NewUserMessage(anthropic.NewTextBlock("Define recursion.")),
    },
}
```